Covered Models, such as Claude Fable 5.1, require 30-day data retention. A Claude API request to one of them from a Workspace with retention off returns an error like this:

"In order to access this model, your organization or Workspace must have data retention enabled."

The exception to the retention requirement is an organization that Anthropic has expressly authorized to use Covered Models under zero data retention.